A direct provider deployment of Office agents (the Claude add-in for Microsoft Office) authenticates against Amazon Bedrock, Google Vertex AI or a gateway instead of Claude.ai. Its custom OpenTelemetry collector receives the core audit payload: prompts, tool inputs and outputs, and document URLs. This payload is identical to what Claude.ai Enterprise organizations receive. What it lacks is user identity, MCP metadata and file upload spans. Because there is no Claude.ai account context, any attribute derived from the Claude.ai user or organization profile is absent.